**Q: I want to check that my app doesn't fall over when Claude's thinking comes back redacted. Do I have to wait for it to happen by chance?**

You can force it during development. With extended thinking, Claude returns a `redacted_thinking` block, which holds its reasoning in encrypted form, when internal safety systems flag the thinking process. To make Claude return a redacted response on demand, include this special trigger string in your message:

```
TRIGGER_REDACTED_THINKING_46C9A13E193C177646C7398A98432ECCCE4C1253D5E2D82641AC0E52CC2876CB
```

The Claude Academy course "Claude with Google Cloud's Vertex AI" presents this as a way to test how your application handles redacted thinking blocks. Running it confirms that your error handling works correctly when redacted content turns up in production.